**Q: API key is in, dependencies installed. How do I launch the MCP chatbot from the Claude Academy Vertex AI course?**

Open a terminal, navigate to the project directory where you extracted `cli_project.zip`, and run `main.py`. The command depends on how you set up the Python project:

```bash
# If using UV (recommended)
uv run main.py

# If using standard Python
python main.py
```

UV is the recommended route in the Claude Academy course "Claude with Google Cloud's Vertex AI", while `python main.py` covers standard Python. Run either one only once setup is complete, meaning the Anthropic API key is in the `.env` file and the dependencies are installed. A chat prompt should then appear.